**Comparison: the privileged memo and the tracker comment**

Step 6 of the launch-review skill, in the product-legal plugin of Anthropic's claude-for-legal GitHub repository, requires Claude to produce two outputs from a legal review of a launch, and neither is optional. The step carries a warning that posting the full privileged memo to a Jira or Linear ticket widely shared with engineering, PMs and other non-legal roles may waive privilege. For that reason the full memo should stay out of any broadly shared ticket.

| | Privileged memo | Redacted ticket comment |
|---|---|---|
| Order | Printed first | Printed second, after a `---` divider |
| Header | Work-product header | `## SAFE TO POST TO TRACKER (non-privileged)`, with no work-product or privilege header |
| Status | Internal legal work product | Non-privileged |
| Destination | Matter file (Drive, DMS or wherever the config says) | The tracker |
| Readers | Only people inside the privilege circle | People on the ticket |
| Risk rationale | Included | Excluded |
| Escalations | Included | Excluded |

The comment holds four things only: a launch status of green, yellow or red, the conditions as bulleted instructions to the PM or engineering, a deadline for each condition, and an owner for each. Internal legal discussion and regulatory citations are kept out of it.

Citations are handled in the memo instead. In the default template, the memo ends with a "Citation check" warning that any cases, statutes, regulations and enforcement actions cited were generated by an AI model and have not been verified against a primary source. Before relying on one, the reader is told to check it in Westlaw, CourtListener or the firm's research platform for accuracy, good law status and current enforcement posture. Citations tagged `verify` carry higher fabrication risk and come first.